On her first day with a company laptop, a backend developer asks Claude to install a package in a Code session. The command can't reach the registry. Under **Settings > Code** she finds two sandbox switches that she can't turn off.

Her company delivers its Claude Desktop on third-party (3P) configuration through an MDM profile and never set the egress allowlist, `allowedEgressHosts`. When configuration comes through the Enterprise Admin Console, a bootstrap server, or a managed source such as an MDM profile, an unset key turns on Claude Code's sandbox. Where the sandbox runs, shell commands in it reach no host, and the **Local sandbox** and **Strict sandbox mode** toggles are on and locked.

The administrator resolves it by adding the registry's host to `allowedEgressHosts` in the configuration. Where the sandbox doesn't run, such as on Windows, an unset key doesn't limit shell commands.